**A reasoning summary is too long for my one-line progress bar. Anything more compact from Claude?** *Mobile layout, streaming, very little room.*

Look at `"titles"`, a beta value of the thinking display setting, which controls the text in a Messages API stream's `thinking_delta` events. It sends short thinking titles that say what Claude is working on, with at most one title in each delta.

The setting has a second beta value, `"updates"`, which carries only the progress updates that some models write between tool calls. Since only some models write those updates, and they fall between tool calls, `"titles"` is the closer fit for a label describing the current work. Both values are in beta, so account for that before shipping.